`oauth_exchange`, unlike `azure`, lets a model gateway learn which person is calling through a self-hosted Claude Managed Agents server. With this credential supplier, the server asks an HTTP callback that you build for an assertion, a signed statement, and the request includes `principal`, the caller that created the session. The callback can therefore issue an assertion for that caller. The `azure` supplier gets a Microsoft Entra ID token issued to the server's own Azure identity, and that token names no person.